**Q: Do I need to fetch the whole `multiagent` config and send it all back just to change the agents my workflows can use?**

No. When an update to a Claude Managed Agents agent (beta) keeps the `multiagent_20261001` type, only what you send changes, and omitted settings or fields keep their stored values. This leaves `subagents` and `advisor` untouched:

```json
{
  "multiagent": {
    "type": "multiagent_20261001",
    "workflows": {
      "type": "enabled",
      "predefined_agents": [{ "type": "agent", "id": "agent_01Lm4cV8yQ2tNs7XbKdR5h" }]
    }
  }
}
```

Two cautions apply. A `predefined_agents` list is never merged: the one you send becomes the entire stored list, so include every agent you want to keep. Also, every object in the update needs its `type`, even when that value isn't changing. The type isn't available on Amazon Bedrock.